**Worked Example: From a Loose Citation to Full Text with Legal Data Hunter**

Suppose a researcher has only a case number for a constitutional court decision, wants to read the decision, and then wants related material. Legal Data Hunter, a legal search plugin in the Claude marketplace, lists capabilities that fit each step. Its MCP server, the connection that gives Claude its tools, offers seven tools, which the listing names without describing them individually. The pairings below follow from the tool names.

1. **Check that the material is in scope.** According to its listing, the database covers EU consolidated law, supreme and constitutional court case law, and official doctrine. A constitutional court decision belongs to the second category. By name, `discover_countries` and `discover_sources` relate to seeing what is available.
2. **Resolve the citation.** Legal Data Hunter resolves loose citations in the form of ECLI identifiers, CELEX identifiers or case numbers. The tool whose name matches this job is `resolve_reference`.
3. **Read the decision.** The plugin fetches full document text, and `get_document` is the matching name.
4. **Look for related material.** The listing describes search "with hybrid semantic + keyword filters," which combines matching by meaning with matching by words. The names `search` and `get_filters` correspond to this step.

The seventh tool, `report_source_issue`, plays no part in this sequence; its name points to flagging a problem with a source.